**Role matrix: who can issue which Claude Enterprise admin key, and where**

Permission to create an Admin API key, the credential that manages or reports on an organization, depends on the key's reach and on its scopes. The table separates keys for one Claude Enterprise organization from keys that span a parent organization.

| Reach | Scopes | Required role | Site |
| --- | --- | --- | --- |
| One organization | Any scope | Primary owner | claude.ai |
| One organization | Compliance API scopes only | Primary owner, or organization owner for their own organization | claude.ai |
| All organizations under a parent | Compliance API scopes | Parent organization owner | admin.claude.com |
| All organizations under a parent | Group scopes only | Parent organization owner or admin | admin.claude.com |
| Parent organization level | `read:analytics` | Parent organization owner or admin | admin.claude.com |

The three admin.claude.com rows depend on Centralized Management, in which the parent organization must be enrolled, and on the parent including a Claude Enterprise organization. These keys are handled on the API keys page (https://admin.claude.com/api-keys) under **Identity and access**, which is also where cross-organization keys are deleted. For the last row, the owner or admin clicks **Create key**, names the key, and selects `read:analytics`; the key then reports usage and cost for the parent organization as a whole.

Holding the role isn't sufficient for some scopes on an Enterprise Admin API key. The Compliance API has to be enabled before its scopes go on a key. Access to the Claude Enterprise Analytics API has to be in place before `read:analytics` does.